**The blocked models are greyed out in the Claude Code picker on claude.ai, so I can take that as proof the restriction is enforced, can't I?**

Not from the picker alone. On claude.ai and in the Claude Desktop app, Claude Code's model pickers hide or grey out whatever your organization's `availableModels` allowlist excludes, which is a convenience for users. The picker's state enforces nothing. Enforcement depends on the allowlist reaching the surface where the session runs. For cloud sessions on Anthropic-managed VMs, for example, that means server-managed settings, and a non-empty list there makes the server reject starting a session on an excluded model.